Claude Platform on AWS has two triggers for Access Transparency, the record of Anthropic personnel access to covered data. It turns on for a workspace when Enterprise Frontier Safeguards (EFS, in beta) is turned on for that workspace, or when a customer-managed key is attached to it. The change happens one workspace at a time and is permanent. An Anthropic account team can tell you which organizations and workspaces have it. Different rules apply in an organization carrying the traffic of customers to whom you offer EFS.